**How can my app find out which Claude models it can call?**

*I'm new to the Claude API and I've been copying model names by hand into a config file. Is there a way to ask the API itself what's on offer?*

Yes. The beta List Models endpoint, `GET /v1/models`, returns the available models, and your application can read the response to work out which ones it can use in the API. Ordering is by recency: models released more recently come first, so the newest releases sit at the top of the list.

```bash
curl https://api.anthropic.com/v1/models \
    -H 'anthropic-version: 2026-10-21' \
    -H "Authorization: Bearer $ANTHROPIC_API_KEY"
```

The models arrive in a `data` array, and each entry carries a unique `id` and a human-readable `display_name`.